**What belongs in the opening request of an async conversation?**

A change to `tools` invalidates the prompt cache, so a developer who relies on prompt caching with the Claude Messages API gains from settling that list early. In a conversation that uses async tools, one entry is easy to postpone because no call may be running yet at the start. That entry is the wait tool. Declaring it up front avoids the cache invalidation that would follow from adding it on a later request.